**Worked example: one wallet, ETH on two chains**

The `tres-asset-balance-validation` skill in the TRES Finance plugin for Claude Code compares TRES balances with DeBank. Its own example wallet holds 0.00956 ETH on Ethereum and 0.001168 ETH on Arbitrum in TRES. For illustration only, suppose DeBank reports 0.00956 and 0.0009 ETH, at a price of $2,000.

**Matching.** Each TRES balance is paired with the DeBank entry of the same symbol and chain, which gives one row for `chain: "eth"` and one for `chain: "arb"`.

**Pricing.** The price comes from the DeBank token:

```python
tres_fiat = tres_amount * price
debank_fiat = debank_amount * price
delta_fiat = abs(tres_amount - debank_amount) * price
```

On Ethereum both columns are worth $19.12 and `delta_fiat` is $0. On Arbitrum the columns are $2.34 and $1.80, and `delta_fiat` is $0.54. A DeFi position token would use the aggregated TRES amount in the same formula.

**Grading.** A delta below 1% is Match (green, `#22c55e`), 1–10% is Minor (orange, `#f59e0b`), and above 10% is Major (red, `#ef4444`). Ethereum is a Match, and Arbitrum, more than 20% apart, is Major.

**Display.** Amounts are limited to 3 decimal places, so 0.00956 prints as `0.010` and both Arbitrum amounts print as `0.001`. Comma separators begin at 1,000, scientific notation applies below 0.000001, and a missing amount prints as an em dash.

**The aggregated alternative.** Summing first would compare 0.010728 with 0.01046, roughly 2.5% apart, in a single Minor row. The skill warns against this kind of false discrepancy: the Ethereum match is masked, and the row no longer shows which chain is out of sync.